"Building with the Claude 5.5 Family," Anthropic's on-demand webinar, includes a portion led by the company's research team. The team walks through how Claude Opus 5.5 and Claude Sonnet 5.5 were built and what Anthropic found when testing them. It also addresses which tasks to run on each model, separating the workloads that still gain the most from frontier intelligence from those that are ready to run faster and cheaper.